**In the project tags response I see `"tags": {"foo": "string"}`. Which part is which?**

Each entry pairs a tag key with this project's value for it. The name on the left is a tag key's `key`, and the string on the right is the value that the project has for that key. In your sample, `foo` is the tag key's `key` and `"string"` is the project's value.

That map is the `tags` field of the `BetaProjectTags` object returned by Get Project Tags, the Claude Admin API call `GET /v1/organizations/apps/projects/{claude_project_id}/tags`, in beta for eligible Claude Enterprise organizations. To read a value, look it up by the tag key's `key`. If the project has no value for a key, that name won't be in the map.